Between deliveries, Hannah, who runs a small furniture workshop, has only a moment to check whether a customer's complaint was fully dealt with: was the email sent, did the money go back, and was it recorded? In Anthropic's Small Business plugin, the ticket-deflector skill's refund-request example ends with a one-line report to the owner that covers those three actions. Using the example's made-up customer and transaction, the line is:

"Reply sent to Sarah M. · Refund of USD 64.00 issued (PP-3847-XXXX) · HubSpot note logged."

The first part confirms the reply went out, the second confirms the refund with its amount and transaction ID, and the third confirms the note was logged in HubSpot. This report is the last step of the example, so Hannah would read it after the approvals, the refund and the sending were done.